**So I dumped video and audio from my Zoom Meeting SDK bot on Linux into video.yuv and audio.pcm. I figured ffplay would just detect the format and play them. Won't it?**

You have to state the format yourself, because raw YUV and PCM files carry no headers. The Linux reference in the partner-built Zoom plugin (anthropics/knowledge-work-plugins) gives these FFmpeg playback commands:

```bash
# Play YUV video (adjust dimensions to match your output)
ffplay -video_size 640x360 -pixel_format yuv420p -f rawvideo video.yuv

# Play PCM audio
ffplay -f s16le -ar 32000 -ac 1 audio.pcm
```

The `640x360` size is an example and must be changed to match the dimensions you captured. In the audio command, `s16le` corresponds to 16-bit little-endian PCM, `-ar 32000` to the typical 32000 Hz sample rate, and `-ac 1` to mono.